Reviewer subagents that nobody requested add time and tokens when Claude Sonnet 5.5 runs at `xhigh` or `max` effort. A system prompt instruction addresses this: tell the model to stop and report once the requested work passes its checks, to begin no additional review or hardening rounds, to launch reviewer subagents only when the user asked for a review, and to note at the end if a deeper review seems worthwhile. Coding tests at `max` effort showed no such subagents, roughly one-third lower session cost, and unchanged quality. The main agent may still review its own work, only less often.